Someone who wants to take a financial workflow in Claude from the research stage through to finished reports, slides and financial models can find an entry for that purpose in the Claude marketplace. The same entry claims that users can tap into their firm's knowledge in order to decide better on deals and investments. Both claims come from the listing for the Hebbia MCP server.